**The paper check for prompt-text candidates**

Pricing an instruction applies when an eval hill-climb on a Claude-powered app aims to reduce cost and the proposed change is prompt text. The calculation multiplies the instruction's per-request input tokens by the requests made per case, then weighs that against the saving the instruction is predicted to bring. It comes first, ahead of any eval run, because some candidates are disqualified on paper and never need a round.